Overnight, a property management company's script that checks stored lease documents started failing with HTTP 400. Malik, who is on call, assumes that a teammate broke the request format, because his error handler treats every 400 the same way.

The script calls the Claude API's Get File Metadata endpoint, `GET /v1/files/{file_id}`, part of the Files API. That endpoint can return four specific error codes, and all four use HTTP status 400:

- `claude_code_key_creator_not_member`
- `cmek_key_disabled`
- `cmek_key_network_blocked`
- `organization_on_hold`

Since they share one status, the number 400 cannot tell them apart. Malik should log the value of `error.details.error_code` from the response body and compare it against these four names. His handler also needs a fallback branch, because this endpoint, like any method in the Claude API, can return the general HTTP errors as well.